**Q: Sales Analytics Agent only works if I hook it up to a live Salesforce connection, right?**

No. The Claude marketplace listing for Sales Analytics Agent, a plugin for preparing Salesforce pipeline reviews, names four ways to give it data, and only two of them are connections:

1. Connect with the Salesforce server that comes included with the plugin.
2. Connect with the CLI, the command-line interface.
3. Try a sample.
4. Use a redacted CSV file.

Someone who wants to look at the plugin first can start with the sample or a redacted CSV. If you choose the included Salesforce server, note that it can also create, update and delete records that your account can edit. Blocking that server's write tools enforces read-only access.